`fx_vol_surface` and `equity_vol_surface` are the two tools in the Volatility Surfaces category (`~~volatility`) of LSEG's LFA MCP Server. `fx_vol_surface` generates foreign exchange volatility surfaces using the SABR model and returns the surface across tenors and delta strikes. `equity_vol_surface` gives equity implied volatility surfaces; it supports equities and indices through a RIC identifier and futures through a RICROOT.